**The `document` content block for PDF slide decks (Claude API, Python SDK)**

A `document` block carries a PDF inside a user message to the Claude API. Its `source` has type `base64`, media type `application/pdf` and the encoded file as `data`. For a multi-page slide deck, the PDF is read in binary mode and base64-encoded, and a `text` block with the question follows the document. The Claude Cookbook runs this with `claude-sonnet-5-5`, which processes both the text and the visual elements of the deck.

```python
import base64
from anthropic import Anthropic

client = Anthropic()

with open("./documents/twilio_q4_2023.pdf", "rb") as pdf_file:
    base64_string = base64.b64encode(pdf_file.read()).decode("utf-8")

question = "What was Twilio y/y revenue growth for fiscal year 2023?"
content = [
    {
        "type": "document",
        "source": {"type": "base64", "media_type": "application/pdf", "data": base64_string},
    },
    {"type": "text", "text": question},
]
response = client.messages.create(
    model="claude-sonnet-5-5",
    max_tokens=8192,
    messages=[{"role": "user", "content": content}],
)
```